Samir administers a fleet of Windows laptops and Linux workstations for an engineering consultancy. He is about to roll out a plugin that connects Claude to the firm's drawing archive, and he is writing an internal note on what each machine will hold once staff have logged in.

The archive connection is a remote MCP (Model Context Protocol) server declared by the plugin, and Claude Desktop on 3P shows it as a connector. One detail belongs in his note: on Windows and Linux, Claude Desktop on 3P stores sign-ins to plugin servers in a file that isn't encrypted. Both of his platforms are affected.

A user who signed in outside **Code** can take that sign-in off the device by opening the server's page under **Plugins** and clicking **Disconnect**.